`b.Name` and `b.JSON.Input.Raw()` are the two values to read when `b` is an `anthropic.ServerToolUseBlock` in the Anthropic Go SDK. This block stands for a call to a server-executed tool on the Claude API, such as code execution. `b.Name` gives the tool's name, and `b.JSON.Input.Raw()` returns the call's input as raw JSON.

```go
for _, block := range response.Content {
    switch b := block.AsAny().(type) {
    case anthropic.ServerToolUseBlock:
        fmt.Println("tool:", b.Name, "input:", b.JSON.Input.Raw())
    }
}
```